**Printing an agent's tool settings after creating it**

After creating an agent in Claude Managed Agents (beta header `managed-agents-2026-04-01`) with the Python SDK, a developer can look at the tool configs on the returned object. Three steps are involved: walk through the agent's tools, keep the one typed `"agent_toolset_20260401"`, and convert each of its configs to a dictionary. The conversion method is `config.to_dict()`.

```python
import json

client = Anthropic()
agent = client.beta.agents.create(
    name="Research Agent",
    model="claude-opus-5-6",
    tools=[
        {
            "type": "agent_toolset_20260401",
            "configs": [{"name": "web_fetch", "blocked_domains": ["ads.example.com"]}],
        }
    ],
)

for tool in agent.tools:
    if tool.type == "agent_toolset_20260401":
        for config in tool.configs:
            print(json.dumps(config.to_dict(), indent=2))
```